The `/search` command is part of the Nimble plugin, a web data toolkit in the Claude marketplace, and it is meant for quick web lookups. The user types the command followed by the query, as in this example:

```
/search latest Python release notes
```

The command is offered in addition to asking Claude in ordinary language to search the web.